**Q: I clicked "Always allow Microsoft 365 tools" by mistake in Claude for Outlook. Where's the setting to revoke it?**

The add-in has no setting that clears a connector's "Always allow" choice. What removes it is deleting the add-in's data on the device, which happens, for example, when you or an administrator clear the Office add-in cache on Windows. A saved permission mode is removed at the same time.

Consider the side effects first. The deletion also takes out chat history, memory notes, uploaded skills, connector registrations, and settings, and it does so for every Claude for M365 add-in using the same storage, not only Outlook. As a lighter measure, you can switch the connector off under +, then "Connectors", though the choice returns when the connector is switched back on.